## The error arrives before the final message is read

Timing decides where the guard goes. In a hand-written Python loop that streams Claude API tool calls with `eager_input_streaming` (tool input sent as it is generated, without server validation), completely unparseable JSON fails while events are still being pulled from the stream. Execution never reaches the read of the final message, so the following arrangement catches nothing:

```python
for event in stream:      # raises here, unguarded
    ...
try:
    response = stream.get_final_message()
except ValueError:
    ...
```

The fix is to move the `for event in stream` loop inside the `try`, because the `ValueError` originates in the stream iterator.